An agent and an environment come together at the moment a session is created in Claude Managed Agents (beta). The environment supplies the sandbox configuration, and the session refers to it by a string ID. In the Python SDK, that string goes in `environment_id`, next to the `agent` argument:

```python
session = client.beta.sessions.create(
    agent=agent.id,
    environment_id=environment.id,
)
```

The same `environment.id` can be passed again for later sessions.